A topic/session name and a display identity are what a Unity app provides when it joins a Zoom Video SDK session. The instruction reads "Join session with topic/session name and display identity," and it falls between setting up the wrapper's event handlers and starting local media. It appears in the Unity Lifecycle Workflow of the Zoom plugin for Claude, published in the partner-built area of the anthropics/knowledge-work-plugins GitHub repository.